A grant-finding service for community theaters asks Claude broad questions that need many lookups. Most of what comes back concerns unrelated funders, and all of it gets counted in the token bill.

That pattern comes from basic web search (`web_search_20250305`) on the Claude API, which loads every search result into Claude's context window whether or not it bears on the request. Dynamic filtering changes the order of work. With `web_search_20260209` or a later version of the web search tool, Claude first writes and runs code that sifts the results, and only the relevant content reaches the context window. Search-heavy requests use fewer tokens as a result. The capability is available with Claude 4.6 and later models and with Claude Mythos Preview, so the service can pair `claude-opus-5-6` with this tool entry:

```json
{"type": "web_search_20260209", "name": "web_search"}
```